**Q: I've done plenty of audio work and was going to treat Zoom's raw PCM as 48kHz. Safe assumption?**

It isn't. According to the zoom-meeting-sdk-windows skill in the partner-built Zoom plugin (anthropics/knowledge-work-plugins), Zoom uses 32kHz, so the sample rate flag is `-ar 32000`. Raw PCM files from the Zoom Meeting SDK for Windows have no header, so you must state the format yourself. The skill explains the ffmpeg/ffplay audio flags this way: `-f s16le` means signed 16-bit little-endian PCM, `-ar 32000` sets the sample rate, and `-ac 1` means mono. For stereo, use `-ac 2` instead. Its playback command is:

```cmd
ffplay -f s16le -ar 32000 -ac 1 audio.pcm
```